**Cache reads near zero on a mid-conversation turn. How do I tell whether my code broke the prefix or there was nothing cached to begin with?**

Look at the `diagnostics` field that cache diagnostics adds to the Claude Messages API response. Provided the turn passed a real `previous_message_id`, a low or zero `usage.cache_read_input_tokens` splits two ways.

If `cache_miss_reason` has a `*_changed` type, your request differs from the previous one, and `type` names what to fix. For example, `tools_changed` points at tools that were added, removed, reordered or serialized differently.

If `diagnostics` is `null`, the requests match and your prefix isn't the culprit. No cache entry was there to read, because it had expired or the prompt is shorter than the minimum cacheable length.

A pending `cache_miss_reason: null`, `previous_message_not_found` or `unavailable` supports neither conclusion.